A dispatcher-assistant vendor for towing companies is one click from agreeing to Anthropic's terms when its admin notices that the wording on screen never refers to the towing companies at all.

That omission matters when offering Enterprise Frontier Safeguards (EFS) to customers on Claude Platform. In the Verification Portal (portal.anthropic.com), the **Enterprise Frontier Safeguards** card under **Programs** should mention the company's customers. When it doesn't, the admin picks **Customer use** at the point where the portal asks, and does so before accepting the terms.

Two cautions apply. The admin can't switch back from **Customer use** on their own, so it should be selected in the organization that carries customers' traffic. And if the portal never presents the option, the admin doesn't accept anyway: setup stops until the Anthropic account team has been asked.